**Q: My Claude Code Remote Control sessions suddenly have my computer's name at the front. Where did that come from, and can I swap it for something else?**

That naming was introduced in Claude Code 2.1.92, released April 4, 2026. Starting with that version, Remote Control session names used the machine's hostname as their default prefix. On a computer whose hostname is `myhost`, a session could be named `myhost-graceful-unicorn`.

The hostname was only a default. The same release made it overridable with the `--remote-control-session-name-prefix` flag, so if you would rather have your sessions labeled with a project or team name, set your own prefix through that flag and it takes the hostname's place.